`anthropic_beta_claude_tag_slack_channel` covers three things for a Claude Tag channel in Terraform: its setup, its settings, and its removal. The resource identifies the channel through its `slack` argument, which takes Slack's own workspace ID and channel ID. Changing `slack` destroys the resource, and destroying it removes the channel from Claude Tag, including its sessions and memory, which can't be undone. It belongs to the Anthropic Terraform provider and uses the Claude Tag API, a beta available to Claude Enterprise organizations only.